`/pre-meeting` is the skill in Anthropic's Claude for Financial Advisors plugin that assembles a prep document for an advisor's client review. It directs Claude to flag compliance-sensitive content. If the document will be shared with the client, Claude is to recommend running the client-facing excerpts through the `/compliance` skill first. `/pre-meeting` itself does not send anything to the client, and sharing remains the advisor's call.